# Worked example: reading a List Agent Versions response from Amazon Bedrock

The beta List Agent Versions endpoint of the Claude API on Amazon Bedrock returns the versions of one Managed Agents agent. This is Anthropic's example 200 response:

```json
{
  "data": [
    {
      "id": "agent_011CZkYpogX7uDKUyvBTophP",
      "archived_at": null,
      "created_at": "2026-03-15T10:00:00Z",
      "model": {
        "id": "us.anthropic.claude-sonnet-5-5"
      },
      "name": "My First Agent",
      "resource_arn": null,
      "type": "agent",
      "updated_at": "2026-03-15T10:00:00Z",
      "version": 1
    }
  ],
  "next_page": "page_N"
}
```

**Where are the versions?** They are in `data`, an array of `BetaManagedAgentsBedrockAgentListItem` objects. This array holds one element.

**What does the element say?** Its `version` is the number 1, its `name` is "My First Agent", its `type` is `"agent"`, and its `id` is `agent_011CZkYpogX7uDKUyvBTophP`. The `created_at` and `updated_at` fields both hold `2026-03-15T10:00:00Z`.

**Which model does it name?** The `model` field is an object rather than a string, so the identifier sits one level down at `data[0].model.id`. The value is `us.anthropic.claude-sonnet-5-5`.

**Which fields have no value?** Both `archived_at` and `resource_arn` are present and set to null.

**Is this the whole list?** No. The top-level `next_page` field contains a string, which is an opaque cursor for the following page. Such cursors match `^page_[A-Za-z0-9_-]+$`: the prefix `page_` followed by letters, digits, underscores or hyphens. On a final page, `next_page` would be null or left out of the response.